### Beta headers and IAM policies

*We're about to add an `anthropic-beta` header to our message calls on Claude Platform on AWS. Which beta permission do I add to the role? The app only sends messages and counts tokens.*

None, because there isn't one to add. Each IAM action also authorizes requests to its route that carry the `anthropic-beta` header. Your app touches two routes, so it needs two route-mapped actions in the `aws-external-anthropic` namespace, with or without the header:

- `CreateInference` for `POST /v1/messages`
- `CountTokens` for `POST /v1/messages/count_tokens`

If the app authenticates with an API key (bearer token) instead of AWS SigV4, also grant `CallWithBearerToken`. That action is an authentication-layer permission and maps to no route.